An infinite loop is the risk when code resends a Claude API request every time a server-side tool turn comes back paused. Counting the retries and stopping at a fixed number, such as five, prevents it. Either design works: a separate resume block after each request, or a main loop that appends the response and resends. Both should limit how many times they resume on `stop_reason: "pause_turn"`.